**From 5,000 salmon to 16 countries**

One farm site holding 5,000 salmon was the starting point for what Anthropic's August 20, 2026 article about monday.com describes as the world's largest family-owned seafood company. By that account, the company now operates in 16 countries. It is Cooke, a family business whose founding dates to 1985 and whose origin is Blacks Harbour, New Brunswick.